A founder building a hotel booking assistant wants Claude to query a reservations service that sits in a private network. Before promising hotel partners round-the-clock availability, she asks what guarantees come with the connection.

The Claude Platform feature in question is MCP tunnels, which link a workspace to private Model Context Protocol (MCP) servers. It is a research preview on the Claude API, and access is requested at https://claude.com/form/mcp-tunnels. Anthropic provides it "as-is": there is no commitment on uptime, on support, or on continuity. The underlying transport comes from a third-party network provider, Cloudflare, which likewise makes no availability commitment for it. Anthropic may also change or discontinue MCP tunnels at any time. The founder can use the preview to try the reservations integration, but she has no platform guarantee on which to base an availability promise to her partners.